**Audit event `access.public_client`**

The Claude apps gateway emits `access.public_client`, carrying the client IP, when it serves a request from outside the private ranges (`10.0.0.0/8`, `172.16.0.0/12`, `192.168.0.0/16`, `100.64.0.0/10`, `127.0.0.0/8`, `::1/128`, `fc00::/7`) while `access_control.allow_cidrs` is empty. The event comes with a logged warning and fires once per process. It doesn't change how the request is answered. Link-local addresses, `169.254.0.0/16` and `fe80::/10`, aren't counted as public. Health probes to `/healthz` and `/readyz` aren't checked, because the gateway answers them before this check runs.